**Does Claude Enterprise's Security Center recommend a value for every setting?**

Not necessarily. Security Center, the page in Claude Enterprise that summarizes an organization's security settings, presents those settings as controls. Every control shows its current value, meaning how your organization has it configured now. A recommended value appears alongside it under one condition: where one configuration is clearly better. So the current value is something you can expect on each control, while the recommendation is reserved for controls with a clearly better option. When both are shown, you can compare your present configuration with the recommended one.